`gh auth login` is the one-time sign-in that lets Claude Code's `/ship` command open pull requests on GitHub. Install the GitHub CLI 2.63 or later, then run it in your shell:

```
gh auth login
```

For GitHub Enterprise, add the `--hostname` option with your host:

```
gh auth login --hostname <host>
```